`support` names a tool category, a group of pre-built tools, in the breakouts of Anthropic's Python Agent SDK workshop (`anthropics/agent-sdk-workshop`). Its four tools are `lookup_customer`, `get_ticket`, `list_open_tickets` and `add_ticket_note`. The category reads from `customers.json` and `tickets.json`, and it suits customer support and account management agents. Listing it in a breakout's `config.py` enables it.

```python
TOOL_CATEGORIES = ["support"]
```